**Q: How did Anthropic decide what to add to Claude for Small Business? Did real owners have any say?**

Anthropic says it built the new release of Claude for Small Business around requests from owners. On its spring Claude SMB Tour, more than 1,000 small business owners in 10 cities told Anthropic what they wanted Claude to take on next. About a third of them asked for help growing the business, specifically generating leads, answering inbound inquiries and writing proposals. Many also wanted their day-to-day reporting handled for them. Those two groups of requests shaped the release, whose new workflows extend Claude from back-office work to growing the business.